# Worked example: finding out who fetched a page in Claude Code

Dana asks Claude Code to check a library's changelog page from several surfaces and wants to know which path each fetch took. One possibility is `web-fetch`, the built-in subagent that receives a URL and a question from Claude through the Agent tool, calls WebFetch, and returns an answer. The other is a direct WebFetch call by Claude, where Claude Code's background-task model reads the page.

She first confirms that the subagent is possible. She is signed in with a claude.ai account and runs a version later than v2.1.287, the minimum.

**Terminal.** The permission prompt is titled `Fetch · from the web-fetch agent`. After she approves it, the line beginning with `Received` shows only a size, in the style of `Received 87 bytes`. Both details point to the subagent.

**VS Code.** The fetch shows up as an **Agent** row, which is the sign on that surface.

**Desktop app and claude.ai/code.** A row appears that opens a subagent pane.

**`claude -p`.** Dana inspects the `system/init` event, which is also the place to look with the Agent SDK. The `agents` list includes `web-fetch` and the `tools` list has no `WebFetch`, so the subagent is in use.

Later she turns the subagent off and starts a new run. The `agents` list still contains `web-fetch`, so that entry alone settles nothing. The change shows in `tools`, which lists `WebFetch` again.